`gaps`, the list of partly migrated steps in the `history-import-status.json` file of Claude Desktop 4.16336.0 and later, leaves out two kinds of work. It never lists chats that a user starts with the cloud provider after the migration to Claude Enterprise. It also never lists Code sessions that Claude doesn't offer to migrate. Examples are sessions in untrusted folders and sessions on an SSH host whose matching folder on this computer isn't trusted.